`role` is the read-only String attribute of the `anthropic_organization_user` data source that gives the User's organization role. The Anthropic Terraform provider, in public beta, documents nine available values for it: "admin", "billing", "claude_code_user", "developer", "managed", "membership_admin", "owner", "primary_owner" and "user".

```hcl
output "user_role" {
  value = data.anthropic_organization_user.example.role
}
```